**`.claude/skills` in a Git repository**

The `.claude/skills` directory is where a repository keeps its project skills for Claude Code. Committing skills there is the simplest way to share them with a team. Anyone who clones the repo receives those skills automatically, and no extra installation is needed. Updates travel the same way: after someone pushes a change to a skill, every teammate gets the new version on their next pull.